**What carries the blueprints into a model-rocket agent's pod?**

An engineer at a hobby-kit maker expects to write a script that moves design files into the agent's sandbox. The company runs self-hosted Claude Managed Agents with sandboxes on Kubernetes, where the server can do that copying through the preview Files API.

Each sandbox pod gets an extra container that copies files in and out. It adds 0.5 CPU and 128 MiB of memory to the pod's limits. The team builds and pushes its image from the top directory of the running release's archive, with `$REGISTRY`, `$TAG` and `$PLATFORM` set as for the other images:

```bash
docker buildx build --platform "$PLATFORM" -f kubernetes/filesync/Dockerfile -t "$REGISTRY/cma-filesync:$TAG" --push .
```

Before copying is turned on, every sandbox image must be built with that archive's scripts and `ant` version. With an earlier image, new sandbox pods can't run any session.